**I figured the `anthropic-storage-broker-*` roles could assume all seven EFS roles, review included. True?**

Not for review. In the Enterprise Frontier Safeguards (EFS) template for a customer-held Amazon S3 bucket, `anthropic-efs-${RoleDigest}-review` trusts a different name pattern, `anthropic-review-broker-*`. The caller must be an Anthropic role in AWS account `804820989669`, belong to Anthropic's AWS organization, match that pattern and have no path.

The session must also use one of these source identities:

- `anthropic-efs-review-cases`
- `anthropic-efs-review-responses`
- `anthropic-efs-review-removal`

Anthropic names each session's job in its source identity, and CloudTrail records that value, so the job behind a review session is visible there.